The same fingerprint came back four times when a developer at a wind farm operator looped over the deployments that connect Claude to turbine telemetry. Two run on Kubernetes and two on Linux hosts, and her loop had reused one set of settings throughout.

Checking the certificate authorities (CAs) of an MCP tunnel in Claude Enterprise means addressing each install separately. On Helm, she prints the CA fingerprint using that install's own name and cluster context. On Docker Compose, she uses that install's own deployment directory.

One kind of repeat is expected: an added host uses its first host's CA. If her second Linux machine was added to the first, the two share a fingerprint. With stopped installs included, she compares the finished list with **Certificates** on the tunnel's page in **Organization settings > Tunnels**.